**Did the SDK or the API reject my Java schema?**

Timing tells you which check failed. If a structured outputs schema is refused before any request has gone out, the Claude Java SDK refused it, since the SDK inspects the schema derived from your class during the `outputConfig(Class<T>)` call. That is local validation. A refusal after the request reaches the Claude API comes from remote validation. When the failure is local, look at the SDK version too, because an old version might reject something that remote validation would let through.